**What a Claude Code hook is**

Hooks, as the plugin-dev hook-development skill defines them, are "event-driven automation scripts that execute in response to Claude Code events." An event is a moment in a Claude Code session, such as the point before a tool runs. The skill names four uses for hooks: validating operations, enforcing policies, adding context and integrating external tools into workflows.